**Q: Am I right that a web search result has the same fields whether the Claude API beta returns it or I pass it in as input?**

Yes, the field names match. In the beta Messages reference, `BetaWebSearchResultBlock` has `type: "web_search_result"` and four more fields: `encrypted_content`, `title` and `url`, which are strings, and `page_age`, which is a string or null.

The input version, `BetaWebSearchResultBlockParam`, carries the same `type` value and the same four fields. Where they differ is `page_age`: in the param object it is optional, so it may be a string, null or left out. The fields `encrypted_content`, `title` and `url` are not marked optional in either object.